**Incident review: a channel rollout that tried to start in thread mode**

*What happened.* A support team used the Claude Tag API (beta, Claude Enterprise organizations only) to set up twelve new Slack channels. Each request also carried this reply mode, which starts a session in a thread under each new top-level message from a workspace member, with some messages excepted:

```json
{"type": "thread"}
```

All twelve requests were refused with `400` and the `error_code` `slack_channel_set_up_settings_refused`.

*Cause.* The `thread` mode is never available in a channel where Claude hasn't been used, even when the same request sets that channel up. Sending `thread` or `always_awake` to a channel where the mode isn't available returns `400`. The single exception is a channel that already stores the mode, which didn't apply to any of the twelve.

*Why the error code misled us.* Our handler read the code as a runner pool problem. In fact it appears for both kinds of refusal when the request also set the channel up:

- A refused reply mode gets `slack_channel_set_up_settings_refused`. Without a setup, the same `400` has no `error_code` at all.
- A request refused under the rules for restricted pools (self-hosted runner pools that only some members may use) gets that code too, in place of `runner_pool_restricted`.

*Changes.* The rollout no longer requests `thread` during setup. It tries the mode in an update after Claude has been used in the channel, and it expects that attempt can fail, because `thread` might not be available to an organization. It skips code channels (channels started from a parent channel) and channels shared with another organization or across workspaces, where `thread` is never available. The `always_awake` mode isn't a guaranteed substitute, since a given channel might not offer it.